**Two of three acceptance checks passed for my effort cut. Adopt?**

No. In an eval-driven cost-reduction search for a Claude-powered app, a candidate change is adopted only if all three adoption gates pass. That applies equally to a prompt edit, an effort cut and a model swap. The gates are:

1. **Quality band:** the held-out score stays within a named band of the incumbent, your current configuration.
2. **Cost margin:** the candidate is strictly cheaper beyond a registered margin, at the stated pricing basis.
3. **Mechanism:** the mechanism you predicted appears in the measurements.

All three are registered before round 1, so they are fixed before any result is in. With one gate failed, your effort cut is not adopted.